**Troubleshooting: the Claude apps gateway exits at startup after a policy edit**

The Claude apps gateway reads `gateway.yaml` once, when you run `claude gateway --config /path/to/gateway.yaml`, and validates the policies under `managed.policies` during boot. Each policy has a `match` block that selects users and a block of Claude Code settings under `code` or `cli`. Check these causes when the process refuses to start.

**The error names a matcher field.** The gateway inspects the `match` block of every policy and the `admin_groups` list. An empty `groups` list, an empty entry inside `groups` or `admin_groups`, or an empty `email_domain` stops it.

**The error names `email_domain`, but the value isn't empty.** The field takes one bare domain, such as `example.com`. After trimming the value and stripping one leading `@`, the gateway rejects anything that still contains `@`, whitespace, or a comma.

**The file uses both settings keys.** A `gateway.yaml` that contains `code` together with `cli`, or together with `settings` (the earlier spelling of `cli`), fails at boot. Move every block under one key in a single edit.

**The gateway is too old for `code`.** That key needs Claude Code v2.1.296 or later on the gateway server, and an older gateway won't start when it encounters the key. Every replica must be upgraded before `code` is added. If you are rolling back to an earlier version, rename `code` to `cli` first.

**The error lists settings keys.** Each `code` or `cli` document is checked against the CLI's settings schema, and an unrecognized top-level key fails boot with an error naming every offending key. The deliberately open parts of the schema, including `env`, `pluginConfigs`, and keys nested under `permissions`, accept arbitrary values, so look at the top-level keys that the error names.